**MCP prompts**

A prompt, in the Model Context Protocol (MCP), is a pre-written set of high-quality instructions that an MCP server defines and makes available. It works as a carefully crafted template. An MCP client, the application connected to the server, can use the template instead of writing its own prompt from scratch. The aim is to give better results than the wording users might come up with on their own.